**The turn ends, but the job hasn't**

A game studio's build bot starts compiling a level, Claude finishes its turn, and the program exits. The build outcome never reaches the conversation.

In an async tool loop on the Claude Messages API, `end_turn` can arrive while a background call is still running. Anthropic's Python example, written for `claude-opus-5-6`, stores the response, waits up to 30 minutes, and sends the late results, the final results of finished calls:

```python
MAX_IDLE_SECONDS = 1800

if not calls:
    add_response(response.content)
    late_results = take_finished(MAX_IDLE_SECONDS)
    if not late_results:
        return
    add_results(late_results)
    continue
```

`calls` lists the `tool_use` blocks. Three application helpers appear: `add_response` and `add_results` update `messages`, and `take_finished` waits up to the given seconds for a running call and collects finished results. The loop ends if nothing finishes in time, or if the turn ended with no call running.